**My dictionary lookup throws on `"Conversation Topic 3"`. Where did that value come from?**

*Python, structured outputs, Claude Opus 4.7. The enum spells it with a lowercase t.*

Claude Opus 4.7, like Claude Mythos Preview and all models versioned 5.5 or lower, can return an enum value that differs from the schema only in capitalization. Given the enum below, the output might be `"Conversation Topic 3"`, which isn't a member. The response still completes normally, without an error or a special `stop_reason`. Match without regard to case:

```python
allowed = ["Conversation Topic 1", "Conversation Topic 2", "Conversation topic 3"]
by_lower = {v.lower(): v for v in allowed}
canonical = by_lower["Conversation Topic 3".lower()]  # "Conversation topic 3"
```

Also keep values that differ only in case out of your enums.